**Async tools and `system.message` in a `requires_action` state**

Async tools, which an agent calls from scripts that it writes, relax one rule in Claude Managed Agents (beta). Normally, a session idle with a `requires_action` stop reason accepts a `system.message` event only when it trails a tool result event in the same request. A session with async tools can, in that same state, accept a `user.message` with a `system.message` after it.